An MCP server connected to Claude Code supplies tools that Claude can call. By default, it loads only its tool names and instructions into context, Claude's working memory. Claude loads the full details of a tool when it needs that tool. Even so, each server takes some space in the finite context window. If you have servers configured for things unrelated to the current project, consider turning them off.